On a farm-management platform, growers chat with an agent that schedules irrigation through a Java function. The developer wants replies to appear as they are written, but fears that showing live text means writing the function-calling loop by hand.

The tool runner in the Anthropic Java SDK, the helper that executes tools on Claude's behalf, has a streaming mode for this. Calling `toolRunner.streaming()` yields one `StreamResponse` per turn of the exchange, and the runner still runs the tools.

Two kinds of broken call get different treatment. When `max_tokens` cuts a tool call off, the runner skips it, so the irrigation function is not invoked. When a call's input is invalid JSON, the runner executes it anyway. The scheduling function therefore needs its own input check: it should confirm that the field and duration it expects are present before it opens any valve.